**`role: "system"` turns created by `system.message`**

`role: "system"` is the form that a `system.message` event takes once the Claude Managed Agents (beta) server processes it. The server takes the event's content and appends it to the session's system context as a turn with that role. Because the operation is an append, the agent's top-level system prompt is left as it was and remains in place alongside the new turn. Sending the event requires that the agent's primary model support `system.message`.